"Unknown tool names are allowed" is a validation rule of the MCP connector, a beta feature of the Claude Messages API. A key in the `configs` object of an `mcp_toolset` may name a tool that the Model Context Protocol (MCP) server doesn't have, and the API accepts it, because a server's tools can change. The toolset below is accepted whether or not the server offers `delete_all_events`:

```json
{
  "type": "mcp_toolset",
  "mcp_server_name": "google-calendar-mcp",
  "configs": {
    "delete_all_events": {
      "enabled": false
    }
  }
}
```